A veterinary clinic's software has four places where it starts the model's reply: an opening brace to get JSON, a category word for triage, "Answer:" to skip pleasantries, and a line recalling the pet's name. A fifth nudges the model past needless refusals. Claude Sonnet 5.6 rejects all of these prefilled assistant turns with a 400 error, and each needs a substitute that matches its job.

- **JSON shape:** use structured outputs, and update the schema keywords and the response handling to suit.
- **Triage category:** structured outputs work, or a tool with enum fields can do the classification.
- **Pleasantries:** ask for a direct answer in the system prompt.
- **Needless refusals:** write clear instructions in the user message, which is usually enough.
- **The pet's name:** move context reminders like this into the user turn.

Each rewritten request to Claude Sonnet 5.6 then ends with a user message.